Stripping of previous thinking blocks on the Claude API takes effect after a tool use cycle finishes, not during it. It is the default on Opus models before Claude Opus 4.5, Sonnet models before Claude Sonnet 4.6, and Haiku models through Claude Haiku 4.5. On the tool result turn, the thinking block is part of the input. At the next `user` turn, the API drops that block automatically even when the application passes it back, and its tokens stop counting toward the context window.